`AnthropicAWS` is the Python SDK client for Claude Platform on AWS. It is platform-specific, currently in beta, and comes with the `anthropic[aws]` package in place of `anthropic[bedrock]`.

```python
from anthropic import AnthropicAWS

client = AnthropicAWS()
```

It takes over from `AnthropicBedrockMantle` if you used Amazon Bedrock `bedrock-mantle`, and from `AnthropicBedrock` or the Bedrock SDK if you used `bedrock-runtime`.